**I assumed Anthropic's CLI and SDKs always share one credentials folder. My Java service on macOS seems to be using a login from weeks ago, though. How?**

They don't always share it. On Linux and macOS with `XDG_CONFIG_HOME` set, the `ant` CLI keeps its profiles in `$XDG_CONFIG_HOME/anthropic`, while the Python, Java, Ruby and PHP SDKs for the Claude API still read `~/.config/anthropic/`. Your Java SDK therefore finds whatever is in that second folder, which may be an older login or none at all.

Windows has a similar mismatch in one case: the PHP SDK before 1.11.0 reads a different folder from `ant`. A miss shows up as a 401 or a credential error. Set `ANTHROPIC_CONFIG_DIR` to the `Config dir` shown by `ant auth status` to align them.